The Helena by Enrich Labs connector does more than the marketing tasks of its AI agent, Helena. Its Claude marketplace listing discloses that the connector can also execute arbitrary shell commands. Two conditions describe where those commands run: the environment is an isolated sandbox, and that sandbox has outbound network access.